Customer-managed encryption keys (CMEK), the feature in which Anthropic encrypts certain stored Claude data with a key that the customer holds, pairs key services with products as follows:

- AWS KMS: Claude Platform and Claude Enterprise.
- Azure Key Vault: Claude Platform and Claude Enterprise.
- Google Cloud KMS: Claude Platform, Claude Enterprise, and Claude Models on Google Cloud (Anthropic managed).